A cluster engineer at a climate modelling group is drawing a map of how simulation jobs travelled from researchers' desktops to the group's servers. He has pencilled in a hop through the AI vendor and wants to know whether it belongs.

He can erase it. In the Claude Science desktop app, jobs, files, and queries go directly from the computer, or from the organization's own compute, to SSH hosts, a Modal account, scientific model endpoints, and cloud storage. The same is true of the external services called by local connectors (Featured and custom), sandboxed code, and remote jobs. None of that traffic passes through Anthropic. His map still needs a separate arrow for requests to Claude, which do carry code and command output to Anthropic. Access to the standalone app ended on December 16, 2026 (January 8, 2027 for Enterprise).